On a shared build machine, a newsroom's headline-suggestion tool signs its Claude calls as a colleague instead of the developer running it. Her shared AWS profile is correct, so she can't see where the other identity comes from.

A Claude Platform on AWS client, such as Python's `AnthropicAWS()`, finds AWS credentials through the standard precedence chain. It looks in four places, in order:

1. Explicit constructor arguments.
2. The environment variables `AWS_ACCESS_KEY_ID`, `AWS_SECRET_ACCESS_KEY` and `AWS_SESSION_TOKEN`.
3. The shared profile.
4. An assumed role or instance metadata.

Her profile ranks third. The colleague had left access keys exported in the machine's environment, and those rank second, so they took priority. Unsetting those variables lets the client fall through to the shared profile, provided the code passes no credentials to the constructor, which outranks everything else.